**Manual setup of the Claude Code GitHub Action**

Manual setup configures the Claude Code GitHub Action, which runs Claude Code inside a repository's GitHub Actions workflows, without the `/install-github-app` command. It needs admin access to the repository and has three steps:

1. Install the Claude GitHub App (github.com/apps/claude) to the repository.
2. Add an authentication secret.
3. Copy a workflow file into `.github/workflows/`.

Once the three pieces are in place, tagging `@claude` in an issue or pull request comment tests the installation.